An analyst on a marketing team messages the cloud administrator, Dmitri: her first Python script was refused with HTTP 403, only moments after he granted her access.

With Claude Models on Google Cloud (Anthropic managed), a 403 comes from Google Cloud and means the caller lacks permission. Dmitri checks two things on the project being called. First, the service `claude.googleapis.com` has to be enabled, so he looks for its name in the output of this command, using the real project ID:

```bash
gcloud services list --enabled --project=my-project-id
```

Second, her account must hold either `roles/claude.user` or `roles/claude.admin` on that project.

Both checks pass. A new role grant or a newly enabled service can take a moment to apply, so he asks her to wait briefly and run the script again.